**`extract_plan_from_text` and its 200-character check (Claude Agent SDK, Python)**

`extract_plan_from_text` is a helper in the Claude Cookbook chief of staff notebook that pulls a plan out of the output of a Claude Agent SDK agent run with `permission_mode="plan"`, the mode in which the agent drafts a plan without executing actions. It matches the text between `<plan>` and `</plan>`, strips it, and returns it only when it is longer than 200 characters. Anything shorter, or no match at all, yields `None`.

```python
def extract_plan_from_text(text):
    match = re.search(r'<plan>(.*?)</plan>', text, re.DOTALL)
    if match:
        extracted = match.group(1).strip()
        if len(extracted) > 200:
            return extracted
    return None
```